# Questions and Answers: What the copilot-kit-ag-ui Quickstart Writes and What It Reuses

The copilot-kit-ag-ui quickstart is a finance assistant chat app in the anthropics/claude-quickstarts GitHub repository, built on a Claude Managed Agent and CopilotKit.

**Where is the code that bridges Managed Agents and the AG-UI protocol?**
The quickstart contains none. The upstream npm package `@ag-ui/claude-managed-agents` does the whole translation. It keeps one AG-UI thread per managed session, streams event deltas for live text previews, turns tool activity into `TOOL_CALL_*` events and thinking into `REASONING_*` events, interrupts on disconnect, and has a per-turn time cap.

**Is the chat interface custom?**
No. The stock `CopilotChat` component, inside `CopilotKitProvider`, renders the conversation. That works because the adapter's `ManagedAgentsAgent` is a plain AG-UI `AbstractAgent`, registered in a self-hosted `CopilotSseRuntime`. The Express file `server/src/index.ts` holds the whole integration, including CORS from `ALLOWED_ORIGINS` and static serving of `web/dist` when it is built.

**What do the chart tools compute on the server?**
Their handlers compute nothing. The visual tools are render-only, so each `backendTools` handler ignores its input and returns a "rendered to the user" ack. Starting numbers come from the agent, and sliders recompute the charts in the browser with no further agent turn.

**Do conversations survive a server restart?**
A restart starts fresh sessions and leaves the old ones undeleted. The thread-to-session store is the adapter's bounded in-memory default, wrapped in `index.ts` only to log the Console trace URL of each new session. The project considers that fine for a demo but not for production, for which the adapter accepts a persistent `sessionStore`.

**How is a change built and checked?**
`npm run build` outputs the frontend to `web/dist`, and `npm start` runs the server without watch, serving that folder if present. `npm run typecheck` covers both workspaces. With no tests in the project, changes are verified by running the app.